Ingrid, a platform engineer, wants to record what Claude Code would have decided about each shell command before her own rules step in. She has held back because she fears that asking would pop up an approval question in front of her colleagues.

It won't. In a Claude Code mod's `tool.check` hook, the handler for the event where Claude Code decides whether a tool call may run, `await next(e)` resolves to Claude Code's own decision. The result is an object whose `decision` is `allow`, `ask`, or `deny`, and no permission prompt appears while `next(e)` runs. Her JavaScript hook can read the value and pass it back unchanged:

```javascript
on('tool.check', { tool: 'Bash' }, async ($, e, next) => {
  const decided = await next(e)
  $.ui.log('Decision: ' + decided.decision)
  return decided
})
```

`$.ui.log` adds a dim line to the transcript that Claude doesn't read.